**`client.chat.completions.create` against the Claude API in Python**

The OpenAI Python SDK method `client.chat.completions.create` can call a Claude model through the Claude API's OpenAI SDK compatibility layer. The client takes a Developer API key and the Claude API base URL, the call names a Claude model such as `claude-opus-5-6`, and the reply text is found at `response.choices[0].message.content`.

```python
import os

from openai import OpenAI

client = OpenAI(
    api_key=os.environ.get("ANTHROPIC_API_KEY"),
    base_url="https://api.anthropic.com/v1/",
)

response = client.chat.completions.create(
    model="claude-opus-5-6",
    messages=[
        {"role": "system", "content": "You are a helpful assistant."},
        {"role": "user", "content": "Who are you?"},
    ],
)

print(response.choices[0].message.content)
```